A help desk vendor gives its Claude Managed Agents agent a token for a ticketing system, and the token is rotated from time to time. The developer needs to pass it through Terraform and later send the replacement.

The beta Anthropic Terraform provider takes secrets through write-only arguments, recognizable by names that end in `_wo`. They require Terraform 1.11 or later. The value comes from a variable declared as ephemeral:

```hcl
variable "ticketing_token" {
  type      = string
  ephemeral = true
}
```

The developer assigns `var.ticketing_token` to the resource's `_wo` argument and also sets the matching `_wo_version` argument. On rotation, she supplies the new token and changes `_wo_version`, since that change is what sends the new value. The exact argument names are on each resource's Terraform Registry page.